Olu admires a colleague who has reviewed Model Context Protocol (MCP) contributions for a long time and thinks she deserves a formal role. He drafts a message asking the group that looks after project rules to promote her.

The MCP Governance Working Group cannot grant that request, because maintainer selection and succession are out of its scope. In the MCP project, Lead Maintainers appoint Core Maintainers, and Core Maintainers approve Maintainers. For his colleague to become a Maintainer, the approval has to come from Core Maintainers, and becoming a Core Maintainer takes appointment by Lead Maintainers. The Governance Working Group may recommend improvements to the process, but it does not pick people. If Olu believes the selection process overlooks steady reviewers in general, that is a process concern he can raise in `#governance-wg` or at the group's monthly working session.